**Files API uploads: would an Anthropic reviewer's view of one appear as an Access Transparency event?**

It wouldn't. Access Transparency records human access by Anthropic personnel only for the APIs and features that zero data retention (ZDR) covers, and ZDR doesn't cover the Files API. Data handled there gets no Access Transparency record.

The same reasoning excludes the Message Batches API and Anthropic-hosted stateful applications. Those three are examples, and anything else outside ZDR is excluded too. To check another API or feature, look it up in the feature eligibility table in Anthropic's data retention guide and see whether it is marked ZDR eligible.